**How a disabled key shows up in the Claude API**

The value `"inactive"` marks an API key that was switched off through the Disable API Key endpoint, after which requests using it are refused. It is one of four possible states, alongside `"active"`, `"archived"` and `"expired"`. Code that checks which state a key is in reads it from the `status` field of the Claude API's `APIKey` object.